One message handler served both the main feed and each helper's detail view in a bird-survey data cleaner. In the detail views, helpers were marked complete the instant they were assigned work, before cleaning a single row.

The cause is how Claude Managed Agents (beta) labels cross-thread messages in a multiagent session, where each agent runs in its own thread with its own stream. Direction is relative to the thread whose stream carries the event, not to the coordinator. A single delegated task appears as:

- `agent.thread_message_sent` on the primary (session-level) stream, because the coordinator sent it
- `agent.thread_message_received` on the child's own stream, because the child got it

The handler treated `agent.thread_message_received` as "a subagent finished," and that reading is wrong on a child stream, where it can be the incoming task. The fix is to tell the handler which stream it is reading and interpret both events from that thread's side.